**How Claude skills adapt to different surfaces**

A Claude skill, a package of specialized knowledge and workflows, is adapted by Claude to the surface it is in, meaning the app where the work is happening. A research skill may produce a Word document in Cowork but detailed data breakdowns in Excel. Some skills may work better on one surface than on others. If you let Claude work across apps, Claude can orchestrate another app to apply the skill.